Gaps in an exported conversation get stamped "never recorded" by a hardware retailer's import script. The retailer manages its own encryption key for Claude Enterprise, and the developer needs to know whether a key outage should produce that stamp.

It should not. With customer-managed encryption keys, the Compliance API encrypts local session transcripts (sessions on users' machines) under that key and returns them as usual. While the key cannot be used, for example because it was disabled, revoked or can't be reached, `GET /v1/compliance/apps/sessions/local/{session_id}/messages` answers 503 Service Unavailable for the affected pages. It never reports those messages as `not_captured`.

The script can therefore treat a 503 page as not fetched and keep `not_captured` as a separate case. Listing sessions and retrieving a session's metadata keep working, so a successful list call says nothing about the key's state.